Error spikes, latency regressions and missing data can be tracked down systematically in a structured diagnosis session run from Claude Code. Incident investigation of this kind is part of the observability lifecycle that the Firetiger plugin covers with its six slash commands, and the one that opens the diagnosis session is `/firetiger:investigate`.